After a connection change over the weekend, Tomasz, who administers collaboration tools at a university press, needs to know how far it reached. Did it touch a single team's Slack workspace, or all of them?

Two activities in the Claude Compliance API feed (`GET /v1/compliance/activities`) cover such changes for Claude in Slack: `slack_workspace_claimed` for a connection and `slack_workspace_claim_revoked` for a disconnection. Both have an optional `scope` field that states the blast radius, meaning how much of Slack the change covered:

- `workspace` means one Slack workspace.
- `enterprise_grid` means every workspace in a Slack Enterprise Grid organization.

If Tomasz finds a `slack_workspace_claim_revoked` activity with `scope` set to `enterprise_grid`, the revocation applied to all workspaces in that Grid organization. With `workspace`, only one was affected. The field is optional and can be null, so his tooling should handle a missing value.